A district technology coordinator wants to read the instructions behind the math lesson plans that teachers get from Claude for Teachers, but she does not know which file holds the math-specific guidance.

The file is `plugin/skills/k12-lesson-plan-creation/references/math.md` in Anthropic's GitHub repository anthropics/k12-teacher-skills. Its title is "Math — lesson pedagogy", and it states its own trigger: it is loaded by `k12-lesson-plan-creation` when the subject is math.

That skill builds classroom-ready, standards-aligned lesson plans, optionally aligned to a teacher's curriculum. It is one of four skills included with Claude for Teachers. The other three are `k12-lesson-differentiation`, `k12-lesson-prep` and `k12-check-for-understanding`. In the math file the coordinator will find rules for clarifying questions, standards grounding, visual scaffolds, curriculum branching and problem sets.